An auction site's listing generator leans on three old tricks with Claude Opus 4.5. It compels a call to one particular tool, tunes the randomness of the output, and writes the opening words of Claude's reply itself. After a bare model swap to Claude Opus 5.6, requests like these can return a 400 error.

Each trick maps to a Messages API setting that must change for Claude Opus 5.6:

- **Forced tool use:** replace it with `auto` when coming from Claude Opus 5, 4.8, 4.7, 4.6, 4.5, 4.1, or Claude Sonnet 5. Claude Opus 5.6 doesn't let you force a tool call.
- **Sampling parameters:** remove them when coming from Claude Opus 4.6, 4.5, or 4.1.
- **Prefilled assistant turns:** remove them when coming from Claude Opus 4.5 or 4.1.

Since the generator starts from Claude Opus 4.5, all three edits apply to it.